**Q: I'm new to plugins, so bear with me. If I add Orion to Claude, are there tools for talking with Orion and for past conversations? What are they called?**

Yes. The Orion by Gravity plugin, which the Claude marketplace presents as a way to get insights from an autonomous AI analyst, provides four conversation tools. Their exact names are `ask_orion`, `create_conversation`, `list_conversations` and `get_conversation_history`.

Of the four, `ask_orion` is the only one that carries the product's name, and the other three have "conversation" in theirs. The plural form appears only in `list_conversations`, while `create_conversation` and `get_conversation_history` use the singular. These tools sit in the plugin's tool list next to others covering metrics, workflows and artifacts.